A meeting-assistant product shows users the current notes its agent has saved, but not the retired ones. Current files sit in `/notes/` and old ones in `/notes-archive/`. The developer has written a filter to strip out archive files, expecting a prefix search to catch both.

The filter isn't needed when listing a Claude Managed Agents memory store (beta), a persistent set of path-addressed text documents. The `path_prefix` parameter scopes the list to one directory and matches whole path segments, so `path_prefix=/notes/` returns `/notes/todo.md` but not `/notes-archive/todo.md`. The value must end with `/`.

In the Python SDK:

```python
page = client.beta.memory_stores.memories.list(
    store.id,
    path_prefix="/notes/",
)
```

To show the archive on another tab, make a second call with `path_prefix="/notes-archive/"`.